A birdwatching society hands Claude a season's worth of sighting notes in one bulk submission. Its Rust program calls `client.messages().batches().create()`, the call times out, and the error comes straight back. The volunteer who maintains it is puzzled, since ordinary message calls that time out get another attempt.

The difference is deliberate. The Anthropic Rust SDK, currently in beta, normally retries timeouts, connection errors, 408, 409, 429 and 5xx responses. Some create methods follow a narrower rule so that a repeated request doesn't produce duplicate resources. `client.messages().batches().create()` is one of them: the SDK sends it again only after a 429 Too Many Requests response or when it can't connect. A timeout or a 5xx server error on that method therefore reaches the program without an automatic retry, and the program decides what to do next.